Against Claude Sonnet 5.5, Claude Fable 5.1's advantage on DeepResearch Bench II depended on which tasks were counted. With both models at `high` effort in Anthropic's November 3, 2026 runs, Fable 5.1 led by 5.2 points (95% interval 4.0 to 6.5) on the 44 fully graded research tasks, costing $6.10 USD per task to Sonnet 5.5's $1.13 USD. Once all 50 tasks were included and refused or stopped attempts scored 0, the scores were 57.0% and 56.8%, a gap of 0.2 points (-5.5 to 5.9).